**Q: I already have a memory that was created outside Terraform. How do I bring it under `anthropic_beta_bedrock_memory`?**

Import it with `terraform import`, which the Anthropic Terraform provider supports for this resource. The import ID has two parts joined by a slash: the ID of the memory store first, then the ID of the memory.

```shell
terraform import anthropic_beta_bedrock_memory.example_beta_bedrock_memory '<memory_store_id>/<memory_id>'
```

Replace `<memory_store_id>` with the store's `memstore_...` ID and `<memory_id>` with the memory's `mem_...` ID. The second part is the memory's ID rather than its path. In this command, `example_beta_bedrock_memory` is the sample resource name, so use the name from your own configuration.